Why would a Claude Managed Agents (beta) session go idle before its workflow run has reported a result? One explanation is a pause. A workflow run (one execution of the agent's multi-agent program) keeps the session `running` while it runs, but a paused run does not, although it has not ended. Reaching the session's budget is an example, and the idle in that case carries the stop reason `budget_reached`. Treat the work as unfinished until that run's `workflow_run.status_ended` arrives.